**Reading three `tool_search_tool_regex_20251119` patterns**

`tool_search_tool_regex_20251119`, the regex form of the Claude API's tool search tool, receives Python `re.search()` patterns from Claude 4.5 and later models. Three common ones show the range:

| Pattern | What it matches |
|---|---|
| `"weather"` | Tool names and descriptions containing "weather" |
| `"get_.*_data"` | Tools such as `get_user_data` and `get_weather_data` |
| `"database.*query\|query.*database"` | The two words in either order |

The bar in the last row is the regex alternation character, and the pattern is sent as `"database.*query|query.*database"`. All of these matches are case-insensitive.